Roughly 75 MB is the size to plan for when a mobile app integrates one of Zoom's two SDKs covered by the Zoom plugin's SDK Size Optimization guide. That one approximate number is given for iOS and Android alike, with no breakdown by CPU architecture. The SDK it describes is the Zoom Video SDK. The guide belongs to `partner-built/zoom-plugin` in the `anthropics/knowledge-work-plugins` repository.